**Choosing a model provider behind the Claude apps gateway**

Six destinations can serve inference for a Claude apps gateway deployment. On AWS there are Amazon Bedrock and Claude Platform on AWS. On Google Cloud there are Claude Models on Google Cloud (Anthropic managed) and Google Cloud's Agent Platform. The remaining two are Microsoft Foundry and Anthropic itself. An administrator declares the destination in `gateway.yaml`, the gateway's YAML configuration file, under the mandatory `upstreams` section.